The communications officer of a charity is drafting a newsletter for supporters in several countries. The draft calls an unnamed volunteer "he" and uses a sports saying that a colleague abroad did not understand. The inclusive language guidance in the brand-review skill, part of the marketing plugin in Anthropic's knowledge-work-plugins repository, addresses both problems. It says to use gender-neutral language, with they/them for unknown individuals, so the volunteer becomes "they". It says to avoid culturally specific idioms because they may not translate, so the sports saying should be replaced with a literal statement. The same guidance also asks for person-first language, meaning wording that names the person before a condition, with the qualifier "where appropriate", so it is not presented as a rule for every case.